UST CarePath is the healthcare offering of UST, a global digital transformation company. According to the UST case study on claude.com, CarePath uses Claude to turn scattered claims and care data into clear next steps. A condition is attached to that use: human approval is required before any member-facing recommendation. CarePath is one of the client systems into which UST embeds Claude.